A negative amount in an alts platform's activity list does not reliably show which way the money moved, and the first row is not necessarily the newest, because records may be ordered by last edit. The remedy for the first problem is to go by the transaction's type; for the second, it is to re-sort by trade date before labeling any activity as recent. Both steps are required of Claude by `/alts-brief`, a skill in the Claude for Financial Advisors plugin from Anthropic.